**Why Claude can't find a calendar**

Malik coaches a youth soccer team and asks Claude when the field is booked. The bookings sit on the league coordinator's Google calendar, which was never shared with him, and Claude finds nothing. His work meetings, which are in a different Google account, don't show up either.

Both results follow from how Claude's Google Calendar connector works. Malik authenticates directly with his Google account, and Claude accesses only data from the account that he connected. His existing calendar permissions apply, so Claude can search only the calendars that he can access. Claude also retrieves the minimum information needed to answer his question. To get the field bookings, Malik needs access to the coordinator's calendar from the Google account that he connected to Claude.